An engineer at a property-management firm is reviewing a tenant-help chat before launch. Claude's replies, served through Amazon Bedrock, appear progressively and look fine on screen. He notices, though, that nothing saves a finished reply and that the code assumes nothing will ever go wrong partway through.

An application using Bedrock's `converse_stream` function typically covers both gaps: it stores the complete message once streaming finishes, and it handles any errors that might occur during streaming. Because the text arrives in small chunks inside `contentBlockDelta` events, the Python code assembles the full message as it goes:

```python
text = ""
for event in response["stream"]:
    if "contentBlockDelta" in event:
        chunk = event["contentBlockDelta"]["delta"]["text"]
        text += chunk
```

Here `response` is what `client.converse_stream(messages=messages, modelId=model_id)` returned. When the loop ends, `text` holds the complete message to store, and error handling should cover the streaming itself.